**Q: A colleague keeps saying "workload authorization grant" about our self-hosted Claude Managed Agents project. Is it a proprietary credential, or something standard?**

It builds on published specifications. A workload authorization grant is a JSON Web Token (JWT) that the self-hosted Claude Managed Agents deployment signs. The deployment sends it to an OAuth authorization server and receives an access token in exchange.

The exchange uses the JWT bearer grant type from RFC 7523, along with two parameters: `resource`, which names the MCP server, and `scope`, which says what access is requested. The grant's `typ` header is `oauth-wag+jwt`, following the Workload Authorization Grant specification, which is a draft. Your authorization server checks that header on each request.